**I only care about joining and video. Am I right that I still have to write out every single method of `IZoomVideoSDKDelegate`?**

You are. The Windows Video SDK delegate reference in the Zoom plugin (repository anthropics/knowledge-work-plugins) states that all 80+ methods of `IZoomVideoSDKDelegate` must be implemented, even if empty. Callbacks you don't use can have empty bodies, but they still have to be in your class:

```cpp
void onProxyDetectComplete() override {
}
```

The same reference explains why the list is so long: the callback count grew significantly in Zoom Video SDK v2.4.x, which added callbacks for subsessions (breakout rooms), broadcast streaming, whiteboard, RTMS (Real-Time Media Streams) and enhanced annotation support.